**"Top-level content" defined for search results**

Top-level content, for search results, means `search_result` blocks placed directly in the `content` array of a user message. The request needs neither a tool definition nor a tool call.

```json
{
  "role": "user",
  "content": [
    {"type": "search_result", "source": "kb://article-1234", "title": "Timeout settings",
     "content": [{"type": "text", "text": "The default timeout is 30 seconds."}],
     "citations": {"enabled": true}},
    {"type": "text", "text": "What is the default timeout?"}
  ]
}
```

The Claude Messages API accepts this form. Managed Agents does not; it takes `search_result` blocks only in tool results.